**Add-ons that stopped loading after an update**

Support tickets arrive the morning after an update: the packaged add-ons that analysts rely on in Claude Desktop no longer load. The administrator changed nothing in the company's third-party (3P) deployment.

The cause is a breaking change in Claude Desktop v1.19367.0 (2026-07-07), which changed the default for Desktop Extensions, the `.dxt` and `.mcpb` files. In 3P deployments they no longer load unless `isDesktopExtensionEnabled` is set to `true` in managed configuration. Previously they loaded by default and only the install UI was blocked, which explains why the analysts' extensions worked while the key was never set. To bring them back, the administrator sets `isDesktopExtensionEnabled` to `true` in managed configuration. An organization that leaves the key unset keeps Desktop Extensions from loading.